**Q: Am I right that every memo from `/legal-clinic:memo` discloses which teaching mode it ran in?**

You are. The `memo` skill in the legal-clinic plugin of Anthropic's anthropics/claude-for-legal repository has three pedagogy postures, `assist`, `guide` and `teach`, which a supervisor's guide selects to control how much the skill does for the student. Whatever the posture, the skill requires the output to include this line:

```
**Pedagogy mode: [assist/guide/teach]** — set by your supervisor's guide. This means I [description of what the student did vs what the skill did].
```

The first bracket is filled with the active posture, and the second with a description of what the student did versus what the skill did.